**Zocks in the Claude marketplace**

Zocks is a listing in the Claude marketplace, found at claude.com/marketplace/plugins/zocks. Its tagline reads "Analyze client conversations, patterns, and insights," and an "Add to Claude" link on the page lets a visitor add Zocks to Claude from there.

The users described in the listing are financial advisors. Zocks connects Claude to the client data those advisors rely on. That data includes conversation intelligence and meeting insights, along with the goals, concerns and planning opportunities captured across every client interaction.

The listing also says what this connection is for. With access to that context through Zocks, it states, Claude can analyze client history to surface tax considerations, estate planning signals and other client-specific insights. The listing describes these as matters that advisors may want to explore further, which places the next step with the advisor.

Eight tools are named on the page. Each tool name begins with a prefix, the opening word or words of the identifier, and those prefixes sort the tools into three groups. Two tools begin with `contacts`, three begin with `meetings`, and three begin with `ai_results`. The `meetings` and `ai_results` groups are therefore equal in size, and `contacts` is the smallest of the three.